**Identifying what a Claude Tag rule event is about**

A rule event in the Activity Feed concerns either a domain entry or a Claude Tag Bundle credential, and the identifying field differs. For a domain entry, read its `id` from `rule_id`; `injected_credential_id` stays unset. For a credential, `ccr_agent_proxy_rule_created` and `ccr_agent_proxy_rule_updated` supply its `id` in `injected_credential_id`. Deletion uses a third field: if the credential was deleted with the Claude Tag API (beta, Claude Enterprise only), `ccr_agent_proxy_rule_deleted` names it in `cascade_trigger_credential_id`.